**Questions inventors may ask about a screened disclosure**

These answers describe the `/ip-legal:invention-intake` skill, which gives invention disclosures a first-pass screen in the ip-legal plugin of Anthropic's claude-for-legal repository.

**What leads to a DECLINE?**
A fatal flag on one of the screens does. The listed cases are a bar from a disclosure over 12 months old with no foreign rights concern, plain obviousness, plain abstractness under Alice (the US eligibility analysis), a technology area outside the company's interests, and fundamental undetectability with no trade-secret path.

**Will I be told why?**
Yes. The skill requires a concrete reason that an inventor can understand, such as which paper barred the invention and when the US one-year bar ran. "Not patentable" does not qualify.

**Can a legally sound invention still be turned down?**
It can. If the technology area is missing from the tech areas of interest in the practice profile, which records the company's patent strategy, the result is often a decline regardless of doctrine. Peripheral technology, incidental to a side feature, is also valued below core technology that forms part of the product's differentiation.

**Does my industry matter?**
According to the skill, it does. Patent-heavy fields such as pharmaceuticals and semiconductors call for filing early or losing the race. Patent-light fields, such as many open-source-heavy software segments, sometimes justify skipping patents entirely and spending the money elsewhere.

**What if I disclosed the invention publicly a few months ago?**
A US public disclosure within one year, or any public disclosure when foreign rights are in scope, is treated as urgent. Claude is told to place "Time-sensitive — US bar runs [date], foreign rights already at risk." at the top of the memo, after the bottom line, because a lawyer needs to see it in the first three seconds.